**Q: Claude Security says "nothing is left to continue." Why?**

The stopped scan's `scan-meta.json` file is gone. In the Claude Security plugin for Claude Code, the recipe behind `/claude-security continue the scan` first finds the scan's last `Workflow` call in the conversation. It then tells Claude to read `scan-meta.json` in that call's `runDir`, the scan's run directory. If the file is no longer there, the recipe has Claude say that nothing is left to continue and stop, without making a new call. When the file is present, Claude goes on to check whether it holds a `revision.commit`, the record of the commit that was scanned.